Amara's game studio runs on Google Cloud, and she is already signed in with the `gcloud` tool. She needs to check on a bulk job sent to Claude and is unsure where her project and workspace belong in the request. On Google Cloud (Anthropic managed), the Retrieve a Message Batch call from the beta Claude API reference uses the host `claude.googleapis.com` and puts both values in the URL path:

```bash
curl https://claude.googleapis.com/v1/projects/$ANTHROPIC_GOOGLE_CLOUD_PROJECT/locations/global/workspaces/$ANTHROPIC_GOOGLE_CLOUD_WORKSPACE_ID/invoke/v1/messages/batches/$MESSAGE_BATCH_ID \
    -H 'anthropic-version: 2026-10-21' \
    -H "Authorization: Bearer $(gcloud auth application-default print-access-token)"
```

The path names the project, then `locations/global`, then the workspace, and after `/invoke` comes the usual `/v1/messages/batches/` route with the batch ID. The bearer token is the access token printed by `gcloud auth application-default print-access-token`.